A Claude Cowork task starts when the user describes it in any conversation. The conversation begins as a chat, and it moves to the cloud once the task needs to run code or work with files. The legacy interface, where the message box shows separate **Chat** and **Cowork** options, adds a step: the user selects **Cowork** first. The Claude in Chrome side panel skips that selection step.